**My last round of eval tuning had the best train score, but an earlier round did better on test. What ships?**

Leave the codebase at the version that won on the test split, even if that means going back to the earlier round. In hill-climbing a Claude-powered app, train cases are the ones read while iterating, so gains there are supporting detail. The headline is the test-score delta between the baseline and the winner, and with a train/test split you already have both numbers from the per-round runs. Report each with a confidence interval. If the delta is within noise of zero, meaning the intervals overlap or a paired test over cases isn't significant, say so plainly and recommend not merging.